Before recommending an add-on to his colleagues, an IT administrator at a trucking company wants to know what the Paycor add-on for Claude actually contains. The HR team asks questions, the finance team works in spreadsheets, and the office staff file paperwork, so he wants to see whether each group is covered.

The Paycor WISE Assistant plugin for Claude includes three skills, each intended for a different kind of request. The first, `ask-wise`, is for HR, payroll, benefits, time or employee-data questions that should be answered from the user's Paycor data. The second, `send-excel-data-to-wise`, is only for Claude for Excel, the Claude add-in running inside Microsoft Excel, and sends data from the open workbook to WISE, Paycor's AI-powered assistant. The third, `upload-to-wise`, is for putting a document into the user's Paycor records. He can match one skill to each team's work.